To trim the CI bill, a construction-estimating startup runs the opening conversation of its summarization test on one Claude model and the follow-up question on another. The test always passes, which makes the lead engineer suspicious.

The suspicion is fair. A model that can't read a thinking block drops it with no error, so the absence of a 400 proves little. A valid test of kept thinking after Claude API compaction (beta) uses a model that runs the prefix check, the comparison of resent thinking with its original conversation, and uses that model throughout: for the conversation, the compaction request and the request after it.

Claude Fable 5.1 was the first model to check sent-back thinking against the conversation, so a single constant does the job:

```python
MODEL = "claude-fable-5-1"
```

Every `client.beta.messages.create` call in the Python test then passes `model=MODEL`.